**The default role of a new Claude API service account**

A service account created with nothing but a name gets the `developer` role in its organization. The request body below, sent to the beta Claude API endpoint `POST /v1/organizations/service_accounts`, produces that result:

```json
{
  "name": "ci-deploy-bot"
}
```

The only other org-level role available is `admin`, and making such an account may call for a user OAuth token or a Console session. The choice between `"developer"` and `"admin"` is made with the optional body parameter `organization_role`.